Automatically uploading recordings to S3 and starting a telehealth project are two uses of the Zoom Video SDK that each have an official Zoom repository. The S3 auto-upload is handled by `videosdk-s3-cloud-recordings`. The telehealth starter kit is `VideoSDK-Web-Telehealth`, whose name is written in mixed case. Both live under github.com/zoom and appear in `community-repos.md`, the sample list of the Zoom plugin in Anthropic's knowledge-work-plugins repository.